Court-reporting software sends the Claude API anything from a one-line spelling query to a full day's transcript. Its developer divided last month's spend by last month's input tokens and is about to use that single rate in a forecast.

That figure needs a check if the model's prices change with prompt length, which Anthropic's Pricing page covers as long context pricing. For such a model, a rate derived from the Usage and Cost Analytics API should be compared against the Pricing page before it is used.

The derivation itself should also separate the traffic. Because prices differ by that dimension here, he adds `context_window` to the `model` and `service_tier` grouping on both `GET /v1/organizations/analytics/cost` and `GET /v1/organizations/analytics/usage`. Once the cents-per-token results are worked out, he sets each beside the published rate for that model before it enters the forecast.